**Our Claude API bill crept up after we registered a pile of MCP tools that nobody has wired into a workflow yet. Coincidence?**

Probably not. Definitions that are loaded into a request cost money even when the model never calls them. Anthropic measured this on August 19, 2026, with a 20-issue triage agent on Claude Sonnet 5 and prompt caching turned on. The agent had two tools of its own, and real definitions from public MCP servers were added on top. With every definition loaded, a run cost $0.55 USD at 7 total tools and $1.02 USD at 502, close to double. Every tool call went to the agent's own two tools, so the extra spend came from carrying unused definitions. Each figure is the mean of three runs at list prices.